A payments product manager at a bank is designing an automated system to process customer transfers, some of which go abroad. She had planned to give it a single rulebook and wonders whether that is enough.

Anthropic's October 30, 2025 article "Building AI agents for financial services" explains why it may not be. One transaction might trigger compliance requirements from several regulators, including the SEC, the FDIC, state banking authorities and, for cross-border payments, international bodies. An AI agent, meaning an autonomous system that handles long-running tasks with minimal human intervention, therefore has to understand more than which action to take. According to the article, it must also know which regulatory frameworks apply to each decision and how to document its actions for different audit requirements. Her design needs to cover all three: the action, the applicable framework and the record.